**Thinking of wiping an app and rebuilding it?**

Rebuilding a Linked billing app from a clean slate costs every existing connection. The replacement gets a different client ID, starts in testing, inherits no spend caps, and needs each customer to link again. Meanwhile the old app's OAuth tokens are revoked, its client ID stops working, and customer-billed requests get refused. Customers learn of it only if the developer tells them first, as Anthropic doesn't email them. All of this follows from the irreversible **Delete app** action in the Claude Platform OAuth beta.